**Q: My SEP on grouping tools falls under the MCP Progressive Disclosure WG. Can the leads just close it without explanation?**

They can close it without asking anyone else, but they cannot skip the explanation. In the Model Context Protocol (MCP) Progressive Disclosure Working Group, triage and closure of SEPs (proposals in the process through which the group's recommendations for protocol changes flow) is an autonomous decision of the WG Leads, with a documented rationale required. That authority covers SEPs within the group's scope, which is the organization of MCP primitives such as Tools, Resources, Prompts and Tasks. If your in-scope SEP is closed, the leads must have recorded why.